**Warning about a large context before changing models in Claude Code**

To show a message like "Switching now re-sends about 180k tokens to the new model. Continue?" and wait for the user's answer, a hook reads the number of re-sent tokens from `context_tokens` in its input and returns the JSON below. The prompt appears for `/model` in interactive sessions only, and on any other surface the same output refuses the change. The hook is registered for PreModelSwitch, the event Claude Code (v2.1.251 onward) fires ahead of a requested switch.

```json
{"hookSpecificOutput": {"hookEventName": "PreModelSwitch", "permissionDecision": "ask", "permissionDecisionReason": "Switching now re-sends about 180k tokens to the new model. Continue?"}}
```